A Clear Street account holder who wants to know about holdings, positions, orders, trades or profit and loss (P&L) can put the question to Claude in everyday wording instead of pulling a report. This works once Claude is connected to the person's Clear Street accounts. The connector that makes the link appears in the Claude marketplace under the name Clear Street Studio.